A game studio's provisioning script labels each service login automatically. It copies the label from an inventory file where some descriptions span two lines, some are empty, and one includes the start of a key, `sk-ant-`, pasted as a reminder.

All three kinds of label break the rules for `display_name`, the required string that names a Bundle credential in the Claude Tag API (beta, for Claude Enterprise organizations only). The name has to fit on one line. A blank name isn't accepted, and neither is any name with `sk-ant-` inside it.

Before calling `POST /credentials`, the script should join multi-line descriptions into a single line, supply a real name where the description is empty, and stop on any label that contains `sk-ant-`. A value such as `display_name="Cloud Storage reports"` satisfies all three rules.